**Does the name I give an MCP server matter, or is it just a label?**

*New to Claude Managed Agents. I was about to call my server "server1" and wondered if that shows up anywhere.*

It is used in two places. First, it links the Model Context Protocol (MCP) server to its tools: the `mcp_server_name` of the `mcp_toolset` entry in `tools` must match the server's `name`. With the Python SDK, these arguments to `client.beta.agents.create` pair up:

```python
mcp_servers=[{"type": "url", "name": "github", "url": "https://api.githubcopilot.com/mcp/"}],
tools=[{"type": "mcp_toolset", "mcp_server_name": "github"}],
```

Second, Claude Managed Agents (beta) surfaces the name on MCP tool events in the session event stream. A descriptive value such as `github` makes it easier to see which server an event concerns.